**I'm building a dashboard for our team's Claude Code usage and wanted to break it down by Claude Code version. I assumed the version would be on every metric, but I can't find it. Same goes for the entrypoint. Am I looking in the wrong place?**

You're looking in the right place; those two attributes are simply off by default. Claude Code leaves both its own version and the session entrypoint out of OpenTelemetry metric and event attributes unless you opt in. Use `OTEL_METRICS_INCLUDE_VERSION=true` for the version and `OTEL_METRICS_INCLUDE_ENTRYPOINT=true` for the entrypoint. In `~/.claude/settings.json` that looks like this:

```json
{
  "env": {
    "OTEL_METRICS_INCLUDE_VERSION": "true",
    "OTEL_METRICS_INCLUDE_ENTRYPOINT": "true"
  }
}
```

Each variable works separately, so enable only the one your dashboard needs.